**My understanding was that the whole Claude 4 generation takes `inference_geo`. One of our older Sonnet jobs returns a 400 when I add it. Bug?**

That is expected behavior if the job uses a Sonnet model earlier than 4.6. Support for `inference_geo`, the data residency parameter that selects where inference runs, covers only four models in the Claude 4 series: Claude Opus 4.8, Claude Opus 4.7, Claude Opus 4.6 and Claude Sonnet 4.6. No Opus or Sonnet version before 4.6 is on the supported list.

Older models don't support the parameter, and requests to them that include it return a 400 error. Either drop `inference_geo` from that job or move it to a supported model such as `claude-sonnet-4-6`.